**Q: Keys only live in source control, surely? I scanned our Git repos for the `limited` sandbox migration and was about to call it finished.**

Repositories are just one of the places to check. For Claude Managed Agents (beta), also search the files, agent prompts and deployments that your sessions use, and review your vault credentials for API keys from any Claude organization. For each key you find, locate the code that calls the Claude API with it from the sandbox.

More work follows the scan. Once the calls are moved out, go back through those same places and remove each API key that another organization owns. Then run the search again and confirm two things: no sandbox code makes a call from your list, and no other organization's API key remains.